**Sandboxed or not? Asking about computer use on Claude Enterprise.**

It is not sandboxed. In its November 20, 2026 announcement of the beta for Claude Team and Enterprise plans, Anthropic warns: "There's no sandbox between Claude and a member's apps, and what's on screen could lead Claude to take unintended actions." With computer use, Claude takes screenshots and works in the apps that each member approves, so the warning has two parts. No isolating layer sits between Claude and those apps, and the content displayed on the member's screen can itself steer Claude into doing something that was not intended.